For a chess-coaching app on the Claude API, one eval checks whether a suggested move is legal, measures how closely it matches an engine's choice, and has a grader rate the teaching tone with reasons. The developer has been formatting all three by hand in a spreadsheet.

The hillclimb report does that formatting from each metric's `kind` in `state.json` (schema `hillclimb/v2`):

```json
"metrics": [
  { "id": "legal", "kind": "binary" },
  { "id": "match", "kind": "float" },
  { "id": "tone", "kind": "judge" }
]
```

A `"binary"` metric is displayed as a percentage with its count, in the form n/N, which suits the legality check. A `"float"` metric is displayed as mean±sd. A `"judge"` metric is also a float score, but each rep (a repeated run of the same case) carries an `explanation`, so the grader's reasons stay attached to the tone score.